**Auditing a Claude Tag Bundle: repository access missing from the lists**

A Bundle can hold write access that no list shows. Personal account repositories are one case, and another is a GitHub Enterprise host that is set up twice or uses a port other than 443. Two more kinds drop out of the lists and can return: a disconnected GitHub organization can work and reappear once reconnected, and so can a repository that the GitHub App stopped reaching, if it comes back. All four are absent from Get Bundle Repositories in the Claude Tag API (beta, Claude Enterprise organizations only).